The Grafana (self-hosted) plugin for Claude Code has two requirements: Docker and a Grafana service account token. What the plugin can do in Grafana depends on the role in use. The Viewer role provides read access, while the Editor role enables write operations on the connected Grafana instance.